Code that continues a turn after each pause keeps sending billable requests to the Claude API, so it needs a ceiling of its own. The developer picks a limit for the turn, keeps a sum as requests complete, and quits when the sum gets there. With the beta Resumable Messages feature, the thing to sum is the `usage` from each request in the turn.